Two colleagues at a furniture retailer disagree about their chatbot's deployment. One wants to investigate why prompt cache behaviour looks odd and proposes cache diagnostics; the other says that feature isn't offered on Google Cloud. Their account turns out to be on Claude Models on Google Cloud (Anthropic managed), so the objection concerns a different platform.

Anthropic operates Claude Models on Google Cloud (Anthropic managed). Google's Vertex AI is separate, though its name in the docs, "Claude Models on Google Cloud (Google managed)", differs by one word. What Vertex AI supports or lacks doesn't carry over to the Anthropic-managed platform, which follows the first-party Claude API apart from a short list of exceptions.

Cache diagnostics is unsupported on Vertex AI, supported on the first-party API and not among those exceptions. The retailer opts in with the `diagnostics` object, with no beta header.